An infrastructure engineer running Claude Code on a self-hosted runner noticed something odd after his organization introduced an approved list of MCP servers. The server named `claude-code-remote` was still loading, although nobody had listed it, yet it offered only its repository tools.

Both observations match the intended behavior. On a self-hosted runner, `claude-code-remote` is one of the servers that skip Claude Code's allowlist check, the step that compares a server against `allowedMcpServers`. Skipping the check comes with a limit: when no entry matches the server, it loads with only its repository tools. He should therefore not read its presence as a hole in the policy, and he should not expect anything beyond the repository tools from it while the allowlist has no matching entry.